**Our smoke test passed for weeks, then broke with 403 `linked_billing_required` once the app left Testing. It sets `bill_to: "user_profile"` like always. What happened?**

Check which organization the test's user profile is linked to. In linked billing on the Claude API (Claude Platform OAuth, beta), a connection ties one of your user profiles to a Claude organization. When that organization is the same one that owns your app, the link works only while the app's status is **Testing**. This 403 goes to organizations that Anthropic has limited to billing customers, and a profile linked to your own organization is one of its causes. Bill a customer's profile instead. Switching the test to `bill_to: "self"` won't help, because your organization can't pay for requests itself.